A workspace ID can come from the environment rather than from code when a Ruby application uses either beta platform client of the Anthropic Ruby SDK. For Claude Models on Google Cloud (Anthropic managed), `Anthropic::GoogleCloudClient` takes it from `ANTHROPIC_GOOGLE_CLOUD_WORKSPACE_ID`. For Claude Platform on AWS, `Anthropic::AWSClient` takes it from `ANTHROPIC_AWS_WORKSPACE_ID`.

```bash
export ANTHROPIC_AWS_WORKSPACE_ID="your-workspace-id"
```

The two clients are part of the main `anthropic` gem, and the in-code way to supply the same value is the constructor argument `workspace_id:`.